"Copy to project" is an export option for Dispatch, the retired Claude Cowork beta, and it is offered on Pro, Max, and Ultra plans. Clicking it in Claude Desktop creates a private project called "Claude Dispatch" and uploads the Dispatch data from the user's computer to their Claude account. Having the new version of projects beforehand is not required. Copying turns it on, which can take a few minutes. Accounts with zero data retention or other compliance restrictions don't get this option.